Debouncing in the Claude Code status line (the bar that shows your configured script's output) is set at 300ms. Rapid changes batch together, and the script runs once after the changes stop instead of once per change. There is an exception: a change to the `command` in the `statusLine` settings skips the debounce, so Claude Code runs the new command right away.